The comps-analysis skill, part of the market-researcher plugin in Anthropic's financial-services GitHub repository, instructs Claude to begin the valuation section of a comparable company analysis with six core columns. They are Company, listed in the same order as in the operating section; Market Cap, the current market valuation; Enterprise Value (EV), defined as Market Cap ± Net Debt/Cash; EV/Revenue; EV/EBITDA; and P/E Ratio, which is price relative to net earnings. EBITDA stands for earnings before interest, tax, depreciation and amortization.